**Do old variants need the new metric too?**

*At round 5 of hill-climbing my Claude app's eval I added a conciseness metric to the grader. I figured it would simply apply from round 5 onward and the earlier variants could keep their original grades. Is that fine?*

No. Re-grade the existing variants in place so that they carry the conciseness metric as well. Otherwise you'd be comparing variants that have the number against variants that lack it, and the comparison wouldn't be apples-to-apples. The order matters: with the metric in the runner's grader and declared under `metrics` in `_state.json`, re-grade the earlier variants, rebuild the report and status table, and only then recommend a winner.